**Five mistaken beliefs about prefills in the Claude Messages API**

*"Any `assistant` message that I write is a prefill."* Position decides it. A prefill is developer-written text in an `assistant` message that sits last in `messages`. The same message earlier in the list is allowed and isn't a prefill.

*"The response repeats my prefill."* On a model that accepts one, Claude continues the text and returns only the continuation. Your code joins the prefill and the `text` value. The technique sets how a response starts, such as opening in a fixed format or skipping a preamble.

*"Models labeled 'previous' still take one."* The cutoff is a version: Claude 4.5 and earlier. The previous models are Claude Opus 5.5 (`claude-opus-5-5`), Claude Sonnet 5.5 (`claude-sonnet-5-5`) and Claude Haiku 4.5 (`claude-haiku-4-5-20251001`). The two 5.5 models fall outside the cutoff, and like all other models outside it they return a 400 error for a prefill. Only Claude Haiku 4.5 has a version within it.

*"Every 4.5 model works."* A model must also not be retired on the platform you use, because all requests to a retired model fail. On Anthropic-operated platforms, Claude Sonnet 4.5 is retired and Claude Opus 4.5 is deprecated. Partner-operated platforms set retirement schedules of their own, so check the model's status for yours.

*"The recommended replacement will behave the same way."* The replacements recommended for Claude Opus 4.5 and Claude Sonnet 4.5 don't accept a prefill. Moving to them requires an alternative: end `messages` with a `user` message, then use structured outputs for JSON that follows a schema, or describe the format in the system prompt.